`caller` is an optional field of type `BetaToolUseCaller` on browser tool use blocks in the Claude beta Messages API, including `BetaBrowserLeftClickDragToolUseBlock` and `BetaBrowserLeftMouseDownToolUseBlock`. A tool use block is the object that represents one tool call. The `caller` field records which party invoked that call: either the model directly, or a server tool acting on the model's behalf.